Telling a quality manager that a process "was drifting" after merely looking at a data file is, in the view of one Claude for Manufacturing skill, the fastest way to lose the room, because the manager will test that claim first. To avoid this, the root-cause-capa skill has code calculate the control limits, the run rules and the group comparisons, leaving only the interpretation of those results to the skill. It names this first governing rule "Compute, do not eyeball."